A stop on a Claude task is a limit enforced by code or the API, such as `max_tokens`, a cap on calls per task or a task timeout. Set above what healthy tasks need, it rarely moves p50 (median) or p90 latency. Its value is judged on the worst case instead, since the tasks it ends are the ones running beyond the healthy range.